# Questions and Answers About Claude with Amazon Bedrock on Claude Academy

**Where is the course, and what does it span?**
Claude with Amazon Bedrock is listed among the courses at academy.claude.com. An introduction gives an overview of Claude models. The body of the course then treats the API, prompt evaluations, prompt engineering, tool use, Retrieval Augmented Generation (RAG), features of Claude, the Model Context Protocol (MCP) and agents.

**Does it teach how to grade prompt results?**
Yes. The "Prompt evaluations" section has a lesson on model based grading and another on code based grading. Before those come prompt evaluation, a typical eval (evaluation) workflow, test dataset generation and running the eval. A 5-minute quiz, the second of eight, ends the section.

**How far does the RAG material go?**
It continues past the basic flow. Chunking strategies for text, text embeddings, the full RAG flow and its implementation are followed by four more lessons: "BM25 lexical search," "A multi-search RAG pipeline," "Reranking results" and "Contextual retrieval."

**Does the MCP section cover more than tools?**
It does. Defining tools with MCP is one lesson among several. Others address MCP clients, project setup, the server inspector and implementing a client. Resources appear in "Defining resources" and "Accessing resources," and prompts appear in "Defining prompts" and "Prompts in the client."

**In what order do these three sections arrive?**
Prompt evaluations comes directly after working with the API. RAG follows tool use, and MCP sits between features of Claude and agents.